**Long Claude responses that get cut off**

Some Claude API workloads run into the limits of a single request. A response may break off partway through a tool call or a sentence. The task may call for a larger amount of output than a request can return, or it may take longer than a request is allowed to run. All three symptoms point to the same beta feature, which pauses the turn and picks it up again with a resumption token: Resumable Messages.